Sofia is the owner of her company's Claude organization. Her engineers have built a package that connects Claude to an in-house inventory system, and she wants staff to have it. She also wants to decide which other add-ons employees can use, and a shared document titled "approved tools" has not been doing the job.

Both needs are met by the controls for desktop extensions, which are installable packages that run Model Context Protocol (MCP) servers locally and give Claude Desktop access to local resources and internal systems. Organization owners can upload custom extensions to their organization, so Sofia can add the inventory extension herself. Owners also control which desktop extensions their users have access to through the desktop extension allowlist. Sofia can replace the shared document with that allowlist.